**Sizing prompts in a product that uses both Managed Agents and the Messages API**

Two parts of a travel-booking product use Claude. Itinerary planning runs on Claude Managed Agents, while hotel descriptions come from direct Messages API calls on the Claude API. The developer hopes to measure the input size for both parts ahead of time.

Token counting, the Claude Platform feature that reports a message's input tokens before it is sent, covers only one of them. It is offered for the Messages API and is not available in Managed Agents, so the itinerary planner has to be designed without it.

The hotel-description calls can be measured. The developer sends the same model ID and messages to `/v1/messages/count_tokens` and reads `input_tokens` from the response, treating the number as an estimate. One limit applies on this side too: the endpoint returns an `invalid_request_error` for the MCP connector and for every server tool except the advisor tool.